# Welcome Letter to a New Teammate: How Our Release-Notes Digest Runs

Hello, and welcome to the tooling group. Your first project is the weekly digest that summarizes changes in the open-source libraries we depend on. It runs on Claude Managed Agents (beta) through the Python SDK, and a few things about it surprise people.

**Why it uses several agents.** The request is always "look into these libraries, then summarize". Work of that shape, with independent pieces such as several sources to research or many files or records to process, fits a multiagent session better than one long single-threaded loop. We would make the same choice if one library's changelog alone could fill the agent's context with reading.

**What a multiagent session is.** One session holds a coordinator agent and the subagents it hands tasks to. All of them work in the same container and on the same filesystem.

**What you will not find in the repository.** There is no scheduler or dispatcher of ours to look for. The coordinator receives delegation tools automatically and decides for itself when to use them. Our client creates one session and reads one stream:

```python
session = client.beta.sessions.create(
    agent=agent.id,
    environment_id=env.id,
    async_tools={"type": "enabled"},
    budget={"type": "limit",
            "max_list_cost": {"amount": "2500", "currency": "USD"}},
)
```

Here `agent` and `env` are the coordinator agent and the environment that we created earlier. The budget amount is in cents, so `"2500"` is a $25.00 cap.

**Headers.** You will see none set by hand. The SDK attaches `managed-agents-2026-04-01` to every `client.beta.agents.*` and `client.beta.sessions.*` call, and multiagent needs no further beta header.